# Connector or file? A decision guide for data-consolidate inputs

The `data-consolidate` skill in Anthropic's Claude for Manufacturing plugin starts from the position that the majority of real manufacturing data comes as a file. Plants already export on a schedule from their MES (manufacturing execution system), historian, inspection system and planning tool, typically to a shared drive. The skill combines that folder with live connectors and explains every unmatched record. These questions settle where each input comes from.

**Is it production output, downtime, quality results or the schedule?** It is a file. These four inputs have no connector and never will, and they arrive as exports to the Microsoft 365 folder:

- Actual production output: MES export, CSV or XLSX.
- Downtime events: MES or historian export, CSV.
- Inspection and quality results: quality system export, CSV or XLSX.
- Planning and schedule: planning tool export, CSV or XLSX.

The skill describes file-only as "the designed path, not the degraded one."

**Is it assets or maintenance work orders?** Use the CMMS (maintenance management system) connector, or the maintenance export if there is none.

**Is it routings**, meaning operations, work centers and setup and run standards per part and revision? Use NetSuite if manufacturing routings are licensed. Otherwise use an ERP export or an Excel sheet. With Infor M3, always use the export.

**Is it operation actuals**, meaning setup and run hours per closed production work order and operation? Use NetSuite closed work orders where licensed, or Infor M3 work order operations. Failing those, use an export or an Excel sheet.

Routings and actuals are often kept in someone's spreadsheet, and the skill counts that as complete input.